A shared helper function in a library-cataloguing service demands two IDs on every Claude call to Amazon Bedrock, and the developer has only one for a village library. Inventing a placeholder for the other is tempting and unnecessary.

The second ID names a Bedrock project, which only end customers using Enterprise Frontier Safeguards (EFS) need; EFS keeps retained data in customer-controlled storage. For a customer without EFS, send just the user profile ID, which identifies the customer to Anthropic. In the Python SDK, that means omitting the `X-Amzn-Bedrock-ProjectIdentifier` header:

```python
from anthropic import AnthropicBedrock

client = AnthropicBedrock(aws_region="us-east-1")

message = client.messages.create(
    model="us.anthropic.claude-fable-5-2",
    max_tokens=128,
    messages=[{"role": "user", "content": "Hello"}],
    user_profile_id="uprof_011CZkZCu8hGbp5mYRQgUmz9",
)
```

Amazon stores and reviews such a request if it is retained. Because this example uses a Claude Fable model, the account's retention mode must be `aws_review` in `us-east-1`; Claude Opus 5.6 has the same per-Region requirement.